**An old request field that no longer switches anything on**

Helga is porting a warehouse-simulation server to Model Context Protocol (MCP) version `2026-06-30`. Her handler contains a branch that starts background work whenever the incoming `CallToolRequest` includes a `task` parameter, and some clients still send that field out of habit.

The branch has to go. In the Tasks extension, `io.modelcontextprotocol/tasks`, defined by SEP-2663 (created 2026-04-27, Final), the `task` parameter on `CallToolRequest` is removed. Servers MUST ignore it, treating it as an unknown field, and must not use it as an opt-in.

Task creation in the extension is server-directed. The client signals support by including the extension in its per-request capabilities, and Helga's server decides per request whether to return a task handle. The `task` parameter works as an opt-in only in the legacy experimental flow on `2025-11-25`.